On a whiteboard at a surveying firm, three candidate labels compete for the folder that teaches Claude to handle PDF site plans: `processing-pdfs`, `pdf-processing` and `process-pdfs`. The developer wants to know whether any of them is wrong.

All three work as Agent Skill names, and each represents a style. The first is gerund form (verb + -ing), which Anthropic suggests considering because it clearly describes the activity or capability the Skill provides. The second is a noun phrase and the third is action-oriented, and both are acceptable alternatives.

The firm's spreadsheet Skill has matching options: `analyzing-spreadsheets` as a gerund, `spreadsheet-analysis` as a noun phrase, or `analyze-spreadsheets` as an action. Since inconsistent patterns within a collection should be avoided, picking `processing-pdfs` means pairing it with `analyzing-spreadsheets`. The chosen value goes in the `name` field of the `SKILL.md` frontmatter.